**Planning a training program and showing funders its impact**

Someone setting up an apprenticeship pipeline, a workforce reentry program or skills training for career changers needs planning documents that can steer implementation and demonstrate impact to funders. Claude can produce these as a single Excel file with several sheets. Any one sheet is usable by itself, while all of them link into a shared framework. This kind of workbook is called a program design toolkit.